Claude Managed Agents operations on Claude Platform on AWS are split between two AWS CloudTrail categories. Most are Data events, which are logged only with explicit configuration and incur extra CloudTrail charges. Vault operations and webhook operations are the exception: they are Management events, logged by default. Other Management events on the platform cover workspace, external key, telemetry destination, compliance and rate limit increase request operations.